**Q: I saw the "creepy test" mentioned in the claude-for-legal PIA skill. That's an actual legal standard, right?**

No. The pia-generation skill in the privacy-legal plugin of Anthropic's claude-for-legal repository says outright that it is "not a legal standard but a useful one." The "creepy test" is the skill's nickname for one intake question put to the product team before a Privacy Impact Assessment is drafted: "Would users be surprised this is happening?" It belongs to a group of four questions about what could go wrong, next to questions on the harm to the person from a leak, the potential for even accidental discrimination, and whether an opt-out exists or should exist.